Standardized `.env` keys for a Zoom Contact Center integration are in `references/environment-variables.md`, next to `versioning-and-compatibility.md` and `samples-validation.md`. Common drift and breaks are in `troubleshooting/common-drift-and-breaks.md`. Platform-specific material sits in `android/`, `ios/` and `web/`, where each platform has a `SKILL.md`, lifecycle concepts, examples, a reference map and `troubleshooting/common-issues.md`. These files, plus folders for concepts and scenarios, a `RUNBOOK.md` and the main `SKILL.md`, make up the Zoom plugin's `contact-center/` skill folder in anthropics/knowledge-work-plugins.